Performance, valuation, fundamental growth and analyst sentiment can all be collected with one request to Claude. For MSFT and AAPL, the example asks for 1-month, 3-month, year-to-date and 1-year total returns, the current price and 52-week high/low, forward P/E ratios, the latest quarter's revenue and earnings with year-over-year growth, consensus analyst ratings and recent earnings surprises. That request is the FactSet prompt that opens the portfolio performance review workflow from Claude Academy. It presumes an enabled integration, and the provider may require its own subscription or API key.